**Q: Do I have to publish my Linked billing app before I can try an end-to-end link with a friendly customer?**

No, the trial run comes before publishing. The order for Linked billing is to set up your OAuth app, link and bill a test customer, and then test and publish the app.

There's one restriction to handle first. While the app isn't live, only its test users are able to link it. Find out who will approve on behalf of your test customer and add that person as a test user before attempting the link. The approver also needs the Admin or Billing role in the customer's Claude organization. Linked billing is a feature of Claude Platform OAuth, a prerelease Beta Service whose endpoints, parameters, and behavior can change.